**Connectors inside bundles in Claude Tag**

A connector, which gives Claude Tag (Claude in Slack) access to a system and stores the credential for it, can be placed in a bundle. Bundles are managed under **Claude's access** in the Claude Tag admin settings. Once in a bundle, the connector travels with that bundle. Admins therefore choose channel by channel which sessions can use the connector's credential.